The provisioning job for a zoo's keeper-assistant agent prints what came back after storing tool access. The developer sent the permission `tickets:read`, but the output reads `"scope": null`.

That credential should not be kept. In self-hosted Claude Managed Agents, a `wag` credential makes the server fetch an OAuth token for the agent through a workload authorization grant (beta). Without a scope, the authorization server's rules set the access rather than the developer's request. The rule is to compare the creation response with what was sent: if the scope or tenant is missing or `null`, delete the credential and add it again, either with a cURL `POST` to `/v1/vaults/<vault_id>/credentials` or with `ant`, passing `auth` in the flag:

```bash
ant beta:vaults:credentials create \
  --vault-id vlt_011CZkZDLs7fYzm3hXhGLUvx \
  --display-name Tickets \
  --beta managed-agents-2026-04-01,self-hosted-2026-12-01 \
  --auth '{type: wag, mcp_server_url: "https://mcp.example.com/tickets", scope: "tickets:read"}'
```

Some `ant` releases silently drop `scope` from standard input.